**MSApps Agents MD Optimizer ships as a single skill, right? And does it cover user-level files?**

Yes on both counts. The plugin's Claude marketplace listing shows one included item, a skill named `agents-md-optimizer`. That skill audits bloated agent-instruction files and rewrites them lean. Its stated scope is CLAUDE.md, AGENTS.md, and their local and user-level variants, so a user-level instruction file falls within what it handles, and a local one does as well. The same `agents-md-optimizer` skill also does the authoring work: it can write a new agent-instruction file from scratch, following the 200-line "recipe book" principle.